# Sorting Zoom Video SDK Linux callbacks by how they identify users

`IZoomVideoSDKUser` is the user object interface of the Zoom Video SDK for Linux. Callbacks on the C++ delegate `IZoomVideoSDKDelegate` may pass a list of these objects, one of them, or none. The classification below takes the user, virtual speaker, recording, live stream, phone and CRC groups from the API reference in the partner-built Zoom plugin (`anthropics/knowledge-work-plugins`).

## A list of users

`onUserJoin` and `onUserLeave` pass an `IVideoSDKVector<IZoomVideoSDKUser*>*` list, preceded by an `IZoomVideoSDKUserHelper*`.

## One user

- `onUserHostChanged` passes the user helper and then a single `IZoomVideoSDKUser*`.
- `onUserManagerChanged` and `onUserNameChanged` have the user pointer as their sole argument.
- `onUserRecordingConsent(IZoomVideoSDKUser* pUser)`, from the recording group, likewise takes only the user.
- `onVirtualSpeakerOneWayAudioReceived(AudioRawData* data_, IZoomVideoSDKUser* pUser)` pairs audio data with a user.
- `onCalloutJoinSuccess(IZoomVideoSDKUser* pUser, const zchar_t* phoneNumber)` pairs a user with a phone number.

## No user

- The other two virtual speaker callbacks, `onVirtualSpeakerMixedAudioReceived` and `onVirtualSpeakerSharedAudioReceived`, take only `AudioRawData* data_`. The virtual speaker trio mirrors the delegate's mixed, one-way and shared raw audio callbacks.
- `onCloudRecordingStatus` takes `RecordingStatus status` and `IZoomVideoSDKRecordingConsentHandler* pHandler`.
- `onHostAskUnmute()`, also grouped under recording, has no parameters.
- `onLiveStreamStatusChanged` takes the live stream helper, `IZoomVideoSDKLiveStreamHelper* pLiveStreamHelper`, and a `ZoomVideoSDKLiveStreamStatus status`.
- `onInviteByPhoneStatus` takes `PhoneStatus status` and `PhoneFailedReason reason`.
- The CRC callback, `onCallCRCDeviceStatusChanged`, takes a `ZoomVideoSDKCRCCallStatus status`.